**Runbook: bringing a second Slack workspace under automation**

Use this runbook when your Claude Enterprise organization adds a Slack workspace and you want Python jobs to manage its Claude Tag settings. Claude Tag is Claude working in Slack channels, and the Claude Tag API (beta, Enterprise only) configures it.

**1. Connect the workspace in claude.ai.** The API can't do this step, because connecting a Slack workspace is a task that stays in claude.ai. The API also needs Claude Tag set up with one or more Slack workspaces, or an Enterprise Grid, before you use it.

**2. Confirm the key.** Calls authenticate with an Enterprise Admin API key, which your primary owner creates. The `read:claude_tag` scope is enough for this runbook's listing step. A job that makes changes needs `write:claude_tag` as well. Put the key in `ANTHROPIC_API_KEY`, where the code below reads it.

**3. Check the beta header.** Each request must carry `experimental-claude-tag-2026-10-21`. The SDK and the `ant` CLI add it for you, and any other client has to send it itself.

**4. List the connected workspaces.** The Python methods live under `client.beta.organization.claude_tag`:

```python
import anthropic

client = anthropic.Anthropic()

for workspace in client.beta.organization.claude_tag.slack_workspaces.list():
    print(f"{workspace.id}: {workspace.slack.workspace_id}")
```

The raw response has the shape `{"data": [...], "next_page": ...}`. The loop fetches further pages as it needs them, so you write no paging logic.

**5. Record the right ID.** Each printed line shows two values, such as `slws_011CZkZnWa7xPc3uJfZe5LgT` and `T01ABCD2EFG`. Save the second one, Slack's own workspace ID, because `slack_channels.create(...)` expects it when you set up channels.